**I'm new to this and following the Claude Cookbook ticket classification guide. How does the Python code connect to Claude, and do I paste my key into the script?**

There's no need to paste it. "Classification with Claude" in the Claude Cookbook (published May 19, 2024) loads the key from an environment variable named `ANTHROPIC_API_KEY`, and sets the model name to `claude-haiku-5-5`:

```python
import os
import anthropic

MODEL = "claude-haiku-5-5"
client = anthropic.Anthropic(
    # This is the default and can be omitted
    api_key=os.getenv("ANTHROPIC_API_KEY"),
)
```

As the comment says, reading from `ANTHROPIC_API_KEY` is the default behavior of the Python `anthropic` client. If that variable is set, you can drop the `api_key` argument and write `client = anthropic.Anthropic()`.